Claude.ai is the general-purpose way to work with Claude, Anthropic's AI. It runs as web, desktop and mobile apps, and it is best for general tasks, research, writing, analysis and file creation. It is only one entry point among several. Claude is also available in specialized tools designed for the places people already work: Claude Code, Claude Cowork, Claude Tag, Claude Design, Claude for Microsoft 365 and Claude in Chrome. Each of those is tailored to specific workflows and use cases.